**Q: I'm maintaining an older integration built on a Claude 3 model, and it sends a message with the "assistant" role even though Claude hasn't replied yet. What is that doing?**

That is pre-filling. In the Messages API, text placed in the `content` parameter of a message whose role is `"assistant"` pre-fills Claude's response, meaning that you supply part of the reply yourself. Developers used the technique to shape or guide what Claude outputs.

This behavior was described for Claude 3-era models in the evaluation log of the Claude Cookbook guide "Retrieval augmented generation", published July 2, 2024, which fits the age of your integration. The assistant message is therefore likely deliberate: removing it would remove the steering that its `content` text applies to the response.